Twelve regional chapters of a hiking-trail nonprofit each have an organization under one Claude Enterprise tenant. The developer of a combined reporting tool has started collecting one credential per chapter and wonders whether a single one could be widened to cover them all.

An existing key cannot be widened. For Claude's Compliance API, the organizations that a Compliance Access Key covers are set at creation. A single-organization key accesses that organization only, and that is what the API settings steps in claude.ai produce.

To reach everything, the tool needs a key for the parent organization, the one that centralizes identity, SSO and SCIM for the linked organizations beneath it. A parent-organization key can access every organization under the parent. It is created under Centralized Management at admin.claude.com, where the required role is parent organization owner, instead of through the claude.ai steps.